`external.tunnelTokenSecretName` and `external.serverCertSecretName` tell the Anthropic Helm chart for MCP tunnels (version 2.1.0, research preview on Claude Platform) which Kubernetes Secrets hold the credentials in a manual deployment. The Secret names are configurable; the keys inside are fixed. The first Secret must contain `tunnel-token`, and the second must contain `tls.crt` and `tls.key`.

```yaml
setup:
  enabled: false

external:
  tunnelTokenSecretName: mcp-tunnel-token   # must contain key: tunnel-token
  serverCertSecretName: mcp-tunnel-cert     # must contain keys: tls.crt, tls.key
```